**"Lay the groundwork" in "AI Fluency for Scientists (beta)"**

"Lay the groundwork" is the opening section of Claude Academy's "AI Fluency for Scientists (beta)". It advises developing a plan before giving an AI any work. The plan covers how to collaborate with the AI and what data the learner feels comfortable sharing with it. Learners finish the section understanding different approaches to collaborating with AI and holding rules for what they want to share.